**Should Tunnel OAuth configuration be on when adding a connector?**

In the standard flow for a tunneled MCP server in Claude Enterprise, it stays off. An Owner (Owner or Primary Owner) receives the connector URL, the authentication settings to pick, and an OAuth client ID if there is one. In claude.ai, that person fills in URL, name, and authentication settings for a custom connector, of type **Web** if the dialog asks, and clicks **Add**. Testing the tunnel with a tool call shows whether the route works. The dialog opens from **Add** or **Add connector** under **Organization settings > Connectors**.